If something goes wrong while building a lesson, the teacher should hear that the documents couldn't be made, not that a script failed. The same principle keeps "JSON", "rendering", "artboards", file names and tool names out of Claude's messages, which should name only what the teacher is receiving. This teacher-language rule is set by `k12-lesson-plan-creation`, a skill in Anthropic's anthropics/k12-teacher-skills repository.